**Sign out everywhere**, the action on the Members page of claude.ai organization settings, and its Admin API counterpart for Claude Enterprise, the beta request `POST /v1/organizations/users/{user_id}/sign_out`, both leave Claude Code cloud sessions running. This holds for sessions on Anthropic's infrastructure and for those in an organization's self-hosted environments. Work that is in progress when the request is sent, or that begins soon after, can fail, but the session itself continues. The person's routines that run on a schedule or on GitHub events keep starting new sessions.